A property-management platform is building an admin screen where staff handle the long-term notes its agent keeps for each building. Before sketching buttons, the developer needs to know which actions exist for a whole collection of notes.

Those collections are memory stores in Claude Managed Agents, currently in beta, and they support six operations: `create`, `retrieve`, `update`, `list`, `archive`, and `delete`. Listing omits archived stores unless `include_archived` is `true`. Archiving makes a store read-only and can't be undone, while deleting permanently removes the store with its memories and versions.

If the code sets beta headers explicitly, store calls use `agent-memory-2026-07-22` on the Claude API, Claude Platform on AWS, and Claude Models on Google Cloud (Anthropic managed). Adding `managed-agents-2026-04-01` to the same call returns a `400` error. On Amazon Bedrock, store requests use `managed-agents-2026-04-01` instead.